An admin hoping to make Claude Tag respond only to mentions across a whole organization has to do it one Slack channel at a time. For each channel there are three ways: its General tab in Organization settings, its Configure page, or a message to Claude Tag in the channel. With `Channel member edits` at `Block`, members lose both the Configure page and the message route, while a channel manager keeps the Configure page. Each route sets `How Claude participates` to `Only when @-mentioned`, which then applies to everybody in that channel.